internal-investigation is a skill in the employment-legal plugin of Anthropic's Claude for Legal, and it backs five commands. `/employment-legal:investigation-open` opens a new internal investigation matter. `/employment-legal:investigation-add` adds documents and notes to an open investigation. `/employment-legal:investigation-memo` drafts or updates the privileged investigation memo. `/employment-legal:investigation-query` asks questions against the investigation log. `/employment-legal:investigation-summary` drafts an audience-specific summary from the memo.